**The no-value filter for project tags**

Filtering for usage with no value restricts a Usage and Cost Analytics API report to the rows that lack a tag value. It's available in the beta reports by project and project tag (header `analytics-usage-cost-2026-08-24`). A project that you tagged may still appear with no value, or with its previous one, if the tag was changed recently. In that case, look at the report again later.